`com.anthropic.models.beta.organization.*` is where the Java SDK keeps the parameter builders for the Claude Admin API, which manages an Anthropic organization. `UserListParams` is the one for listing members. The built params go to `client.beta().organization().users().list(params)`, and `.autoPager()` on the result lets a for-each loop run across pages automatically.

```java
var params = UserListParams.builder().limit(10).build();
for (var user : client.beta().organization().users().list(params).autoPager()) { /* ... */ }
```